**Q: Settings file is edited for workload authorization grants. How do I apply it and confirm it took on self-hosted Claude Managed Agents?**

Restart your servers, then read the log of each one. Every server must log three things:

- your `mcp.allowed_hostnames` list
- `workload authorization grants are signed`
- `cma-server listening`

Seeing them on one server isn't enough when you run several. Compare the logged host list with what you intended, because a set `CMA_MCP__ALLOWED_HOSTNAMES` variable overrides the file even when it's empty. The restart is the final operator step for this beta feature, in which your server gets an OAuth access token for each agent.